Claude Desktop v20.10192.1 and v20.3155.2 were releases with no managed configuration changes. v20.3155.2 is dated 2026-12-28, and v20.10192.1 is dated 2026-12-29, the same day as v20.10192.0. Neither version added an MDM key or a JSON setting, and neither changed an existing one. The nearby releases that did bring new keys were v20.3155.1 (2026-12-24) and v20.10192.0.